`adspirer-analytics-competitor-research` is one of the skills in the Adspirer Marketing Analytics plugin for Claude, made by Adspirer. It has two jobs: finding wasted ad spend, and researching the ads that competitors are running. For the competitor research it draws on public ad libraries. A user asking where budget is wasted is one case it is intended for.